**Fast mode: how to request it**

Fast mode is a Claude API setting for speeding up output. A request turns it on with two things together: the parameter `speed` set to `"fast"`, and the beta `fast-mode-2026-02-01`. Of Claude Opus 5.5, Claude Sonnet 5.5 and Claude Haiku 5.5, only Opus 5.5 supports it. In the Anthropic Python SDK, both values go into the request's keyword arguments, as the Claude Cookbook's latency optimization notebook does when a configuration asks for fast speed:

```python
kw = {"model": "claude-opus-5-5"}
kw |= {"speed": "fast", "betas": ["fast-mode-2026-02-01"]}
```